Two kinds of Claude adoption by a single company were reported in Anthropic's enterprise announcements on Oct 28, 2026: Claude was integrated as part of the company's Quanta platform, and Claude was rolled out across the company's own business. The headline, "IDC brings Quanta into Claude and adopts Claude across the company", identifies the company as IDC.